# Code review: a Claude Code mod that places a transcript row

The submitted JavaScript mod uses `$.ui.place` (Claude Code v2.1.314 or later) to add a row, a line in the terminal transcript, when the user runs `/build-status`.

```javascript
on('command.run', { command: 'build-status' }, async ($) => {
  await $.ui.place({ id: 'build status!' })
  return {}
})

on('ui.render', { component: 'Placed' }, async ($, e, next) => {
  const { Text } = $.ui.resolve(e)
  return Text({ children: ['Build: passing'] })
})
```

**The `id` breaks the naming rule.** An `id` is a name you make up, but it is limited to 1 to 64 letters, digits, `_`, or `-`. The space and the `!` have to go, so use `build-status`. If the mod later has more rows in the transcript, give each a separate `id`.

**The result is ignored.** The call doesn't always show a row, and this command would then show nothing. Fall back to a text reply:

```javascript
const placed = await $.ui.place({ id: 'build-status' })
return placed.isPlaced ? {} : { text: 'Build: passing' }
```

**The render hook claims every row.** A `ui.render` hook for `{ component: 'Placed' }` runs for all mods' rows. Testing the `id` alone is not enough, since another mod can use the same one. Check the plugin too:

```javascript
if (e.props.plugin !== $.plugin.name || e.props.id !== 'build-status') return next(e)
const { Text } = $.ui.resolve(e)
return Text({ children: ['Build: passing'] })
```

**Running the command twice won't add a second line.** As long as the first row remains in the transcript, calling `$.ui.place` with the same `id` adds no row and resolves with the first row's `requestId`. When the status changes, redraw the row.